# Troubleshooting: `ant beta:bedrock:*` commands stop without sending a request

**Symptom.** You run `ant beta:bedrock:agents list` with `ant`, the official Claude Platform CLI, and it stops before any request goes out, naming credentials that aren't for Amazon Bedrock.

**Why it happens.** The `beta:bedrock:*` commands target `https://bedrock.{region}.amazonaws.com/anthropic` and run only on Bedrock. When other credentials are in use, they halt and tell you which ones. A single exception exists: `--base-url` given on the command line, with credentials that are sent there.

**Check 1: see what is active.**

```sh
ant auth status
```

**Check 2: confirm that Bedrock was selected.** Just two settings select it: the `ANTHROPIC_BEDROCK_REGION` variable and the `--bedrock-region` flag. Having `AWS_REGION`, `AWS_PROFILE` or `AWS_BEARER_TOKEN_BEDROCK` in the shell isn't enough, since AWS machines define those for other tools.

**Check 3: look for settings that outrank Bedrock.** Even with a Bedrock region named, each of these takes precedence:

- `ANTHROPIC_API_KEY`
- an auth token
- a profile named with `--profile`
- Google Cloud settings
- Claude Platform on AWS settings
- Microsoft Foundry settings

Remove the competing setting and run `ant auth status` again.

**Related problem: Bedrock is selected, but requests aren't signed with your AWS credentials.** Normally the CLI signs with anything the AWS default credential chain locates, including an IAM role, environment keys or `AWS_PROFILE`. A set `AWS_BEARER_TOKEN_BEDROCK` replaces signing: the CLI sends that value as a bearer token. To return to signed requests, clear it:

```sh
unset AWS_BEARER_TOKEN_BEDROCK
```